**Q: If I wanted the riv2025-long-horizon-coding-agent-demo to build a different app, what would I need to supply?**

You would define a new project. In this repository, a project is a named set of prompts stored under `prompts/{project-name}/`, and you select it with the `PROJECT_NAME` environment variable. The only required file in that folder is `BUILD_PLAN.md`, the specification that the agent reads and implements.

Only one project exists, `canopy`, whose folder `prompts/canopy/` also holds `EXAMPLE_TEST.txt`, `DEBUGGING_GUIDE.md` and `system_prompt.txt`. The `prompts/` directory is baked into the Docker image at build time. The repository is archived, and its README describes the code as a starting point rather than a production-ready template.